Connectors let Claude Cowork work directly with a user's systems. For a metrics narrative, which is a written explanation of what moved in a product metric and why, the user adds one connector per tool that Claude should use, such as Amplitude or Databricks. Permissions and access stay under the user's control. With the Databricks connector, Claude queries the metrics tables directly, so the narrative cites the same numbers that appear on the dashboards.